# Troubleshooting: no Compliance API toggle in the Claude Console

**Symptom.** Your Claude Console organization on the Claude API shows a page-not-found error on the **Compliance** page, or the page loads without a **Compliance API** section.

**First checks.** Confirm that you hold the admin role, then find out whether the organization has a parent organization. A parent is the organization at the top of a Claude Enterprise tenant that centralizes identity, SSO and SCIM; the workload organizations under it are linked organizations. Parents never show up at `platform.claude.com`.

**Linked, without Enterprise Frontier Safeguards (EFS).** The Console has nothing for you to turn on. Ask whoever manages the parent to enable the Compliance API, or contact your account team. At the parent level, the primary owner enables it on the claude.ai API settings page. Under Centralized Management, a parent organization owner uses `admin.claude.com/api-keys` instead. Once enabled there, it extends to all linked organizations, in claude.ai and in Claude Console.

**Linked, with EFS.** Accepting the EFS and Enterprise Data Controls terms turns the Compliance API on. Linked Console organizations that have accepted those terms skip the standard setup steps.

**Admin role, no parent.** If you are an admin of an organization with no parent and the page or section is still missing, self-service enablement might not be open to your organization. Reach out to your account team or Anthropic support.